A team lead at a small software shop notices that two of her developers work with Claude Code in completely different ways. One keeps a single terminal session open all day, and the other starts fresh with every prompt. She wants something official to read on the subject.

Anthropic's guide "Using Claude Code: session management and 1M context" covers it. It was published on April 15, 2026, and written by Thariq Shihipar, a member of technical staff at Anthropic working on Claude Code. The guide announced that Anthropic had released a new slash command to help users understand their Claude Code usage:

```
/usage
```

Conversations with customers informed the feature. What came up again and again in those calls was how much variance there is in the way users manage their sessions, especially with the update to 1 million context in Claude Code.